Fields such as `model`, `max_tokens` and `messages` look the same in batch processing as in an ordinary Messages API call. With the Anthropic TypeScript SDK, a developer nests those fields under `params`, adds an identifier called `custom_id`, and places the resulting object in a `requests` array. That array is the input to the `create` method of the SDK's batch namespace, `client.messages.batches`.

```typescript
const client = new Anthropic();

const batch = await client.messages.batches.create({
  requests: [
    {
      custom_id: "my-first-request",
      params: {
        model: "claude-opus-5-6",
        max_tokens: 1024,
        messages: [{ role: "user", content: "Hello, world" }]
      }
    }
  ]
});
```